Every turn from the seating-chart agent at a wedding-planning service started failing on Tuesday, even for requests that have nothing to do with the internet. That morning, the operator had given agents web access on the company's self-hosted Claude Managed Agents server:

```yaml
web_tools:
  enabled: true
```

The server reaches its inference provider through a model gateway, and that is the first place to look. If a gateway rejects the `web_search` and `web_fetch` tool definitions once web tools are on, every turn fails for agents that use the default toolset. The seating-chart agent uses that toolset, which fits the symptom.

The operator should contact the gateway's owner and ask for confirmation that the gateway forwards both tool definitions unchanged to a provider that runs them. That confirmation belongs before enabling web tools on any server behind a gateway.